**Checklist for debugging an absent thinking block?**

*I'm writing a runbook for our on-call team. When a Claude API response arrives with no `thinking` block, what should they check, and in what order?*

There are four causes, listed from most likely to least:

1. **No need to think.** With adaptive thinking, Claude skips thinking on requests it can answer directly. Raise effort if those requests needed more reasoning.
2. **Off by default.** Some models leave thinking off until you set `thinking`.
3. **Forced tool call.** With `tool_choice` set to `any` or a named tool, the response starts with the call. Use `auto` and say in the prompt when to call the tool.
4. **Setting changed during a tool loop.** The API can drop thinking for that request without an error. Change the setting between turns.